An airport wayfinding kiosk is being ported from the Claude API to Claude in Microsoft Foundry. On the Claude API it gets quick replies from Claude Fable 5.2 by sending `speed: "fast"`, and the developer plans to paste that request over unchanged.

Foundry selects fast mode differently. In Claude in Microsoft Foundry, fast mode for Claude Fable 5.2 has a model ID of its own, so the choice is made by where the request goes. The kiosk sends its requests to a `claude-fable-5-2-fast` deployment and leaves the `speed` parameter out.

One condition applies: this option exists for Foundry deployments hosted on Anthropic, so the developer should confirm the hosting option first. On any platform or hosting option where fast mode isn't listed for the model being adopted, `speed: "fast"` should be removed as well. The Foundry code path thus omits `speed` in both cases.